A maintenance planner has a press that failed overnight and is still down. A likely cause has been suggested, but the technician's check was skipped. She wants to know how this will read in the morning report.

In Anthropic's Claude for Manufacturing plugin, any downtime record from the `breakdown-diagnosis` skill appends into the downtime log and the exceptions of the `daily-production-report` skill, with no transformation step. The record's contract governs how it appears. An ongoing outage has a null duration rather than zero. A safety flag leads with its `safety_reason`. An advisory cause is attributed as proposed rather than established, with its `technician_step` beside it, as in *"proposed; technician step skipped"*.

Her press record, once its `safety_flagged` value has been checked and is present, therefore carries a null duration and a cause marked as proposed.